**`claudeAiImport.automatic3pImport` (beta)**

`automatic3pImport` is a beta boolean subfield of `claudeAiImport`, added in Claude Desktop v1.44121.1 (2026-09-02). It defaults to `false` and is independent of `enabled`. When it is `true` and `deploymentOrganizationUuid` is set, the app copies this computer's earlier third-party sessions into that organization's session store. The sessions copied are those stored before an organization ID was configured. The copy runs in the background, once per device.

```json
{
  "claudeAiImport": {
    "automatic3pImport": "<boolean>"
  }
}
```